Farah's data notebook app has a toggle that puts its assistant into read-only mode. Her first implementation rebuilds the system prompt with a "do not modify files" paragraph and returns to the same session, but Claude doesn't receive the new paragraph.

In the Claude Agent SDK, instructions that change during a running session belong in the conversation, not in `systemPrompt`. By default (Claude Code v2.1.265 or later), Claude Code records the system prompt on the first request and reuses it until the session is compacted.

Farah has two routes. She can include the new instructions in the next user message her app sends. She can also return them as `additionalContext` from a `UserPromptSubmit` or `PostToolUse` hook callback, which the SDK inserts into the conversation. The same approach covers a user who edits the agent's configuration in her app partway through a session.